# Troubleshooting: expressions rejected by the Cookbook's example calculator tool

This entry covers the example `calculator` tool in the Claude Cookbook recipe "Tool evaluation" (September 2025), a Python recipe whose agent loop calls `claude-sonnet-4-6` through the Anthropic SDK. The symptoms below are ones that agents recorded in the recipe's sample evaluation report.

**Symptom: an expression containing `^` returns an error.**
The tool expects Python-style exponentiation. Replace `^` with `**`. Agents that began with the caret had to send the expression again in the `**` form.

**Symptom: `sqrt` fails.**
The function errors in this tool. Raise the value to the power 0.5 instead. For the larger root of 3x² - 7x + 2 = 0, this expression returned 2.0:

```python
(-(-7) + ((-7)**2 - 4*3*2)**0.5)/(2*3)
```

**Symptom: the result cannot be rounded.**
`round()`, `int()`, `math.floor()` and the other `math` module functions are unavailable. The rounding has to happen outside the tool. On the mortgage payment task, the calculator produced 1,013.3706196517716 and the agent shortened it to 1,013.37 by hand.

**Not a cause of errors: scientific notation.**
Numbers in `e` notation are handled correctly. The photon energy expression below returned 3.614181818181818e-19:

```python
6.626e-34 * 3e8 / (550e-9)
```

**If you maintain a tool like this one.**
The three workarounds above adapt the caller to the tool's limits. In their written feedback, the evaluating agents proposed changing the tool instead: add common functions such as `round()`, `sqrt()`, `sin()` and `cos()`, make the `math` module available, and accept more than one syntax style for everyday operations such as exponentiation.